An operations engineer is deploying a video bot on an office Linux server that sits behind a proxy, and he wants logs about connection trouble and recording state. In the Zoom plugin's Linux Video SDK example, "Session Join Pattern", the `BotDelegate` class overrides these `IZoomVideoSDKDelegate` callbacks for recording, network and security, but only as empty stubs:

```cpp
virtual void onCloudRecordingStatus(RecordingStatus, IZoomVideoSDKRecordingConsentHandler*) override {}
virtual void onUserRecordingConsent(IZoomVideoSDKUser*) override {}
virtual void onProxyDetectComplete() override {}
virtual void onProxySettingNotification(IZoomVideoSDKProxySettingHandler*) override {}
virtual void onSSLCertVerifiedFailNotification(IZoomVideoSDKSSLCertificateInfo*) override {}
virtual void onUserVideoNetworkStatusChanged(ZoomVideoSDKNetworkStatus, IZoomVideoSDKUser*) override {}
```

The first two cover cloud recording status and user recording consent, the next two cover proxies, one covers failed SSL certificate verification, and the last covers a user's video network status. Since each body is `{}`, the example prints nothing for any of these events. He adds logging statements to the proxy, certificate, network and recording status methods.